**Q: What's off-limits in the applying-brand-guidelines example skill in claude-cookbooks? Are stock photos and slide animations banned outright?**

Neither is banned outright, because both rules carry a condition. The skill's list of prohibited elements has five entries: clip art or stock photos without approval; Comic Sans, Papyrus or decorative fonts; rainbow colors or gradients; animations or transitions unless specified; and competitor branding or references. So clip art and stock photos are allowed only with approval, and animations or transitions only when they are specified. The entries on fonts, rainbow colors or gradients, and competitor material are listed with no such condition. The list is part of the Quality Standards for Acme Corporation, the skill's made-up sample brand.